**Which endpoint fetches one memory out of a memory store in the Claude API?**

Use Retrieve a Memory, a beta endpoint of the Claude API. It is a GET request whose path names first the store and then the memory:

```
GET /v1/memory_stores/{memory_store_id}/memories/{memory_id}
```

A memory is a text document kept at a path inside a memory store, and this call returns exactly one of them as a `BetaManagedAgentsMemory` object. Both IDs in the URL are yours to fill in: the store's ID looks like `memstore_...` and the memory's ID looks like `mem_...`. Since the endpoint is in beta, Anthropic's example requests include the header `anthropic-beta: agent-memory-2026-07-22`.